`auto` replaces forced tool use when Messages API code migrates to Claude Opus 5.6 from Claude Opus 5, 4.8, 4.7, 4.6, 4.5, 4.1, or Claude Sonnet 5. Older starting models have more settings to drop. From Claude Opus 4.6, 4.5, or 4.1, remove sampling parameters. From Claude Opus 4.5 or 4.1, remove prefilled assistant turns as well.